**I'm new to Anthropic's Terraform provider. How do I look up a skill that already exists instead of creating one?**

Use the `anthropic_skill` data source. In Terraform, a data source reads an object rather than creating it, and this one, part of the Anthropic Terraform provider (`anthropics/anthropic`), reads a skill. It takes two arguments, both optional. The first is `skill_id`, a String holding the skill's unique identifier. The second is `find_one_by`, a nested set of attributes that acts as a filter.

```hcl
data "anthropic_skill" "example" {
  skill_id = var.skill_id
}
```

Keep in mind that the provider is a public beta. Anthropic warns that as development continues there may be breaking changes that require updates to your configuration.